**Sandbox identity decides, sandbox input doesn't**

The identity of an agent sandbox, pod identity being one example, is what your back end uses to determine which Linked billing customer the sandbox serves. A value that the sandbox sends is never an acceptable basis for that decision. The answer matters because it selects which customer's OAuth access token the sandbox receives, and whoever holds that token can bill the customer until it expires. Linked billing is in beta as part of Claude Platform OAuth.